Readable log output in the Zoom plugin's Windows Meeting SDK example depends on turning `ConnectionQuality` enum values into text. A switch statement handles the seven values, giving the labels "Unknown", "Very Bad", "Bad", "Not Good", "Normal", "Good" and "Excellent". Anything the cases do not match falls to the default, which also yields "Unknown". The `QualityMonitor` class keeps this mapping in a private method named `QualityToString`, which returns a `const char*` and is called when quality is logged.

```cpp
std::cout << "Video: Send=" << QualityToString(videoSend) 
          << ", Recv=" << QualityToString(videoRecv) << std::endl;
```